Developers who need to list, fetch, download or delete Zoom cloud recordings through the Zoom REST API can find the relevant endpoints gathered in one reference file. It is titled "REST API - Recordings" and belongs to the rest-api skill of the Zoom plugin for Claude, which lives in the `partner-built/zoom-plugin` directory of the anthropics/knowledge-work-plugins repository on GitHub.